Authenticating with the Claude API, sending basic requests, managing conversations, writing system prompts and generating structured output are the fundamentals a developer needs first. In the Claude Academy course "Building with the Claude API", which is retiring soon, those five subjects are grouped in the part where learners are told to start, and that part is titled "Accessing Claude with the API".